`cc-plugin-diff` is one of the mods built into Claude Code. It supplies both views that the `/diff` command opens for reviewing working-tree changes: the diff panel, used in fullscreen rendering, and the diff dialog, used in the classic renderer. You can disable the mod in `/plugin`. Doing so doesn't remove `/diff`; the command then opens Claude Code's earlier panel and diff viewer instead.